Some self-hosted Claude Managed Agents servers run an egress gateway, and in that case each session's tools have to be pointed at it before the worker begins. The release archive includes a script for this job at `image-build/with-egress.sh`. When you build your own sandbox image, place a copy in `/usr/local/bin`, make it executable, and give it the name `cma-with-egress`, so the full path is `/usr/local/bin/cma-with-egress`.